**Which startup programs have taken Kindora on, and did any of them put money in?**

Anthropic's case study reports that Kindora was accepted into three accelerators: the AWS/Deloitte Social Entrepreneur Accelerator, the Blackbaud Social Good Startup Program, and Camelback Ventures. Of the three, Camelback Ventures provided a $50,000 SAFE Note investment. Kindora is the company co-founded by Justin Steele and Karibu Nyaggah that uses Claude to help nonprofits filter thousands of potential funder matches down to the few worth pursuing.